**Our admission policy blocks edits to Secrets, so the owner-reference loop in the `v1beta1` move fails. Can I skip Secrets?**

Yes. When you move self-hosted Claude Managed Agents sandboxes on GKE to the Agent Sandbox `v1beta1` API, the last step (step 6) rewrites owner references. If a policy refuses the Secret edits, remove `secrets,` from the resource list:

```bash
for object in $(kubectl -n cma get pvc,pods,services -o jsonpath='{range .items[?(@.metadata.ownerReferences[0].apiVersion=="agents.x-k8s.io/v1alpha1")]}{.kind}/{.metadata.name} {end}'); do
  kubectl -n cma patch "$object" --type=json -p '[{"op":"replace","path":"/metadata/ownerReferences/0/apiVersion","value":"agents.x-k8s.io/v1beta1"}]'
done
```

Skipping them leaves you an ongoing chore. Each time a sandbox created before the move is deleted, delete the Secrets whose names begin with `<sandbox-name>-nonce`. If those Secrets remain, that sandbox's session can't get a new sandbox.